**Offline tools, connected session**

Whatever the Claude Code session reads is still sent to the model service, even though the design and prediction programs it drives can work without a network. That offline operation depends on preparation: model weights and target files are downloaded beforehand, and for cluster runs the weights are built into the container image. This is the network arrangement described for Binder Gauntlet, the `binder-gauntlet` skill in Anthropic's `anthropics/life-sciences` repository.